One setup for a job-ad rewriting service on the Claude API screened well but cost far more per task than the owner allows. In a measured latency search, a configuration (model, effort and thinking setting) that measures above the cost limit by more than the noise is marked "above your cost limit" and gets no full pass over the eval, the project's scored tasks. Noise is the gap between two runs of today's setup, and a cost within the noise of the limit counts as within it. The configurations still in play run the full eval. Afterward the developer carries forward the best one within the cost limit, the best at no more than today's cost where that is a different one, and every configuration tied with either.